An entry such as `acme/*` follows the `owner/*` form, which a Claude Tag Bundle takes only in its write access list, `repositories`. It covers every repository that the GitHub App reaches in the GitHub organization `acme`. The coverage isn't fixed at the time the entry is added: repositories that the App reaches in that organization later are covered too. The form is available through the Claude Tag API, a beta for Claude Enterprise organizations only.